The per-request image cap on the Claude API is 100 for models that have a 200k-token context window and 600 for every other model. On claude.ai the cap is counted per message and stands at 20. These counts are maximums, and a request may be stopped earlier by the request size limit. That limit is 128 MB on the first-party Claude API, while other platforms set limits of their own.